Whether a running session gets an orderly shutdown when its self-hosted worker goes away depends on how the worker ends. In the Claude Managed Agents beta, teardown happens only if the worker is canceled. It then closes the session before exiting, just as it would after a call to `POST /v1/environments/{environment_id}/work/{work_id}/stop`. When the process is killed outright, none of that cleanup runs, so cancellation is the way to retire a worker that still has a session in progress.